CLA.md, a file in the GitHub repository anthropics/anthropic-sdk-rust, holds the Individual Contributor License Agreement ("Agreement") v2.2 for the Anthropic SDK for Rust. That SDK provides access to the Claude API from Rust applications. The agreement refers to the SDK as "the Project" and states that it is owned and managed by Anthropic, PBC, which the text calls "the Company" throughout.